Finding text that contains the exact keywords of a query is done with classic text search, and that approach is called lexical search. Finding text that relates to the query in concept is done with embeddings, and that approach is called semantic search. When a retrieval-augmented generation (RAG) pipeline uses both on one question and combines the output, the Claude Academy course "Claude with Amazon Bedrock" refers to the arrangement as hybrid search.